**Q: On Windows, our project's Claude Code settings set `SystemDrive` under `env`, and it has stopped taking effect. Where should it go?**

Move it to user settings or managed settings. On Windows, Claude Code 2.1.285 (September 29, 2026) changed the `env` entry in project and local settings so that it no longer sets these variables:

- `ALLUSERSPROFILE`
- `SystemDrive`
- the `CommonProgramFiles` variables

Shifting the variable from project settings to local settings won't help, because both levels are affected. User settings and managed settings are the two places to set them instead. The change was specific to Windows, and it covered the variables named above.